**5-minute versus 1-hour prompt cache as pauses increase**

The 5-minute and 1-hour prompt cache settings on the Claude API trade places as more turns arrive after a long pause. Anthropic compared them on a 20-issue triage job with Claude Sonnet 5.5, three runs per case. Without pauses, the 5-minute setting averaged 19% less than the 1-hour setting. With 5% of turns paused it averaged 5% more, a gap inside run-to-run variation. With 10% paused it averaged 54% more.